A DevOps administrator edited a timeout in Claude Code's managed settings, redeployed it, and saw no change in the coding sessions that staff launch from the desktop app. A colleague had configured a similar wait time for the app months earlier.

The two settings overlap, and one wins. In Claude Desktop on 3P, the managed-configuration key `inferenceStreamIdleTimeoutSec` sets the extra seconds to wait for model output on a stream that sends only keep-alive pings. While that key is set, it takes priority over `CLAUDE_STREAM_IDLE_TIMEOUT_MS` in Claude Code's managed settings for sessions that the app starts.

To change the wait for those sessions, the administrator edits `inferenceStreamIdleTimeoutSec`, giving an integer number of seconds from 300 to 1,800. The key applies to the Gateway provider only, has a default of 300 and exists since version 1.44121.1.